URL validation is the security rule that restricts the Claude API's web fetch tool to URLs already present in the conversation context. Three places qualify: user messages, results from client-side tools, and earlier web search or web fetch results. A URL that never showed up in any of them is rejected with `url_not_in_prior_context`. The same error applies when the URL showed up only in a source that the `url_sources` parameter has excluded.